During a chat on an Android device, an offer of help with a device app can appear automatically. This happens when Claude judges that one of its Android app features, for instance composing an email or working with the calendar, would be useful. The offer stays inside the conversation and lets the person review and act from there. It takes the form of a card or prompt in Claude on Android.